A wedding planning platform's engineer has the support email open and three hundred lines of copied output on the clipboard. Claude still can't reach the team's vendor lookup tool, and pasting everything at once would take a second.

The tool is a Model Context Protocol (MCP) server that Claude reaches through an MCP tunnel in Claude Enterprise. Tunnel logs, such as those of the tunnel client and the proxy, can hold sensitive data. Reading the lines is therefore the step that comes before sending them.

After that review, the engineer sends the log lines to the Anthropic account team, which is where a problem goes when a fix doesn't work. The same message carries the tunnel ID and domain, the time of the failure, and the output of the tunnel client's `doctor` command.